Owen is chasing memory growth in a long-running worker that shares one cancellation signal across many requests. He traces it to a patch he wrote for anthropic-sdk-typescript, which attaches an inline arrow function to the caller's abort signal.

The repository's CLAUDE.md describes this mistake as "Leaking through abort listeners." A listener on the caller's signal lives as long as that signal does, and so does everything its closure captures. An arrow function written inline captures the whole enclosing scope, including the request body and options. A long-lived signal then keeps all of that from being collected.

The fix is to build the listener in a small separate function that takes only what it needs. `_makeAbort` in `src/client.ts` does this, so Owen moves his listener into a function of the same kind and passes in only the values required for aborting.